**`secret`: required when a self-hosted session attaches memory**

`secret` is the per-session field of a work item, the unit of work that a self-hosted Claude Managed Agents (beta) worker claims. `EnvironmentWorker` authenticates with it when it downloads memory stores. While memory support is enabled on the worker, every session with attached stores must arrive with this value. A work item for such a session that lacks it fails, and the worker does not fall back to running without memory. In a per-session container the value is read from `ANTHROPIC_WORK_SECRET`.